A tool call that a hook deferred can be run when a session picks up again through `resume` or `continue`. Since release 0.3.328, the Claude Agent SDK for TypeScript has had a switch that prevents this. Placing it in settings does not work; the place for it is the `env` option. The switch is named `CLAUDE_CODE_DISABLE_DEFERRED_TOOL_RESUME`.